**TestChimp MCP: a QA workflow driven from Claude**

TestChimp MCP is an entry in the Claude marketplace, found at claude.com/marketplace/plugins/testchimp-mcp. The entry presents TestChimp as a "QA platform for coding agents," where QA stands for quality assurance, and it names four activities that a user carries out from Claude: planning, writing, running and maintaining tests.

According to the listing, TestChimp gives Claude a full QA workflow for a repository. The workflow depends on a connection to the user's TestChimp project, from which it reads coverage signals. Three are named: scenario coverage, API contract coverage and TrueCoverage. The last of these is derived from real user behaviour.

Planning and writing both touch the test material itself. Test plans are kept as Markdown files inside the user's repo. Where coverage is missing, TestChimp MCP writes Playwright tests or fixes existing ones, which ties the test-writing work to the gaps in coverage.

Running tests is handled selectively through a feature called Smart-Smoke. When a change is made, Smart-Smoke executes only the tests that are relevant to that change.

Taken in order, the listing describes a connection that reads coverage from a TestChimp project, plans stored as Markdown in the repository, Playwright tests written or repaired to close gaps, and Smart-Smoke runs limited to what a change makes relevant.